The monthly recap is a feature of the Claude apps that shows a person how they have been using Claude. It covers the topics they spent time on, when they tend to reach for Claude, and where they might try something new. Its design aim is to reflect those patterns back without judgment, so that the person decides what, if anything, to change. The recap is offered on Free, Pro, Max, and Ultra plans, not on Team or Enterprise, and it appears only while memory is turned on.